Suppose a fallback model answered one turn of a conversation, yet the next turn goes back to the first model, and so does every turn after it. With Claude Platform's client-side fallback middleware (in beta, it retries refused requests on listed models from the SDK), this happens when nothing has tracked which model answered. The remedy is to pass one and the same state object with every request in that conversation.